`read:compliance_org_settings` was a separate scope that the effective organization settings endpoint of Anthropic's Compliance API required before June 30, 2026. It has since been retired, and the endpoint now requires `read:compliance_org_data`. The old scope cannot be selected or granted when a Compliance Access Key is created, and it grants no access. Keys that hold only this scope are still shown in the `api_keys` list of the endpoint's response, which keeps them visible for audit and cleanup.